Only a recent sign-in lets a Claude user set up, change, or turn off two-step verification by text message, the texted six-digit sign-in code. Logging out, signing back in, and heading directly to Settings > Account restores that ability. If the feature is already on, that new sign-in needs a code, so anyone unable to get texts at their number should stay logged in and leave "Sign in again" unclicked. The prompt for this situation reads "For your security, sign in again to change this setting."